**Why did Ambral's CTO settle on Claude for coding? Did he actually try anything else?**

He did. In Anthropic's November 17, 2025 article on three Y Combinator startups building with Claude Code, Ambral CTO Jack Stettner said: "I tried every coding tool, and I experimented with basically every model. I just think Anthropic's models are the best at tool use right now, and that translates to code." That was his own judgment at the time. His three-phase workflow, in which Opus 4.1 handles research and planning and Sonnet 4.5 handles implementation, prevailed over the other workflows he tried. It was influenced by some of the work Dexter Horthy was doing at HumanLayer, another YC startup profiled in the article.